**Q: Aren't `PreToolUse` and `PermissionRequest` basically the same hook in Claude Code? I switched my logging script from one to the other and now it misses most calls.**

They fire under different conditions. `PreToolUse` hooks run before every tool call, whether or not the call needs permission. `PermissionRequest` hooks run only when Claude Code is about to ask you for permission, or when it would otherwise auto-deny a call that can't prompt. A call that goes ahead without needing a prompt therefore triggers `PreToolUse` alone.

For logging each call, go back to `PreToolUse`. For reacting to permission prompts, `PermissionRequest` is the fit. Both match on the same tool name values, and neither event fires for `EndConversation` calls.